In the Anthropic Python SDK, `organization.rate_limits.list` takes a `group_type` argument, and `"batch"` restricts the Rate Limits API response to the organization's batch limits. The default client reads an Admin API key from `ANTHROPIC_API_KEY`. Iterating the result fetches more pages automatically, and `if entry.models` guards entries that have no models.

```python
client = anthropic.Anthropic()

rate_limits = client.organization.rate_limits.list(group_type="batch")

for entry in rate_limits:
    models = f" ({', '.join(entry.models)})" if entry.models else ""
    print(f"{entry.group.type}{models}")
    for limit in entry.limits:
        print(f"  {limit.type}: {limit.value}")
```